`mcp__` and `ant__` are prefixes that a custom tool's name can't begin with in Claude Managed Agents, and the name also can't match a built-in agent tool such as `bash` or `read`. Breaking either rule returns a 400. An agent that already stores an `ant__` tool faces two further restrictions. The only update it accepts is one that sends `tools` without that tool, and a new session that would run with such a tool is refused with a 400.